**Q: I noticed PostHog in the Claude marketplace. What does that connector actually do?**

The PostHog connector, listed on the Claude marketplace at claude.com, links Claude to PostHog. Its listing sums up the purpose in one line: "Query, analyze, and manage your PostHog insights." Once connected, you work with your product data through natural conversation, so you ask Claude in the chat about what PostHog holds. The listing page has an "Add to Claude" option, which opens in a new tab. The listing also names the tools the connector provides, which cover queries, insights, dashboards, feature flags and experiments.